Qlik MCP, the integration in the Claude Marketplace that connects Claude to a Qlik Cloud tenant, names its listed tools with the prefix `qlik_`. Among them are these tools for apps and dashboards:

```
qlik_create_app
qlik_describe_app
qlik_cancel_app_reload
qlik_create_sheet
qlik_add_chart
qlik_add_filter
qlik_clear_selections
qlik_describe_exclusion
```

The first three refer to apps by name, while the others refer to sheets, charts, filters, selections and exclusions.